`isDesktopExtensionEnabled` must be set to `true` in managed configuration for Desktop Extensions (`.dxt` and `.mcpb` files) to load in third-party (3P) deployments. Claude Desktop v1.19367.0 (2026-07-07) made this a breaking change to the default. Before that version, Desktop Extensions loaded by default and only the install UI was blocked.